**How do I see everyone we've invited to our Anthropic organization without clicking around by hand?**

Call the Claude API's List Invites endpoint. It is a `GET` request to the path `/v1/organizations/invites`, and the full URL is `https://api.anthropic.com/v1/organizations/invites`. The endpoint lists the organization's invites, returning them in the `data` array of the response.

```bash
curl https://api.anthropic.com/v1/organizations/invites \
    -H 'anthropic-version: 2026-10-21' \
    -H "Authorization: Bearer $ANTHROPIC_API_KEY"
```

Results come back in pages of 20 by default, so a long invite list takes more than one request unless you raise the `limit` query parameter. Every query parameter on this endpoint is optional, which means the bare request above is already a complete call.